# Design note: how member-made plugins spread in a Claude organization

In Claude Team and Enterprise organizations, a plugin that a member made can reach colleagues by three paths. Owners control each one from **Policy** in **Organization settings**.

**To named people.** The **Skill sharing** switch governs whether members can share their skills and plugins with specific people in the organization.

**To user groups, on Enterprise only.** **Share with groups** extends sharing to user groups. It depends on the first path, so **Skill sharing** must be on too. Where **Policy** is its own page rather than a tab of **Plugins & skills**, look for **Members can share plugins with groups**.

**To the organization's library.** A member on a Team or Enterprise plan uses **Publish to org**, found on the plugin's page. Owners determine whether members may publish at all and whether each request is held for approval.

Sharing outlasts the sharer's membership. After someone leaves the organization, the people they shared items with can go on using those items. Owners are told about this in **Organization settings**: the **Inventory** tab of **Plugins & skills**, or the **Plugins** page in the layout with a **Library** group, displays a notice counting the former members who still share items.

Ending that access takes a deliberate action. Besides working through the notice's **Review** option, an Owner can open a former member's item straight from the **Inventory** tab or the **Plugins** page. The item's page has **Stop sharing** and **Delete**.